To see how many pull requests and lines of code a team shipped with help from Claude Code, an organization on Claude for Teams or Claude for Enterprise turns on contribution metrics, a public beta feature of the Claude Code analytics dashboard. The numbers leave out two kinds of usage: work done through the Claude Console API and work done through third-party integrations. Only repositories hosted on github.com are covered.